An application that tracks changing state, such as the current step of a workflow, and wants to pass it to the model as the operator has to express that state in words or another textual form. The restriction comes from the Claude API channel involved: the mid-conversation system message, whose content accepts text and nothing else. A JSON example, valid where the model and platform support these messages (not Claude Sonnet 5):

```json
{"role": "system", "content": "The workflow has moved to the review step."}
```